**Q: I want my mute button to stay in sync in a Zoom Video SDK web app, even when the host mutes everyone. What should I listen to?**

Use `current-audio-change`, the Zoom Video SDK for Web event that reports the current user's audio state. Its payload has three fields: `action`, `type` and `source`. The Zoom plugin's event-handling guide handles four values of `action`. On `'join'`, the `type` field says whether audio was joined by `'computer'` or `'phone'`. The `'leave'` action means the user left audio. On `'muted'`, the `source` field carries a value such as `'active'` or `'passive(mute all)'`, and `'unmuted'` covers the reverse change. The guide's example calls `updateMuteUI(true)` for `'muted'` and `updateMuteUI(false)` for `'unmuted'`.